**Glossary for operators of GitHub-connected Claude Managed Agents sessions**

**GitHub access.** The Claude Managed Agents capability of mounting a repository into a session sandbox and connecting to the GitHub MCP server for pull requests. Its status is beta on every model.

**`managed-agents-2026-04-01`.** The required beta header. Beta headers give access to experimental features before they become part of the standard API.

**Supported platforms.** The Managed Agents API offers GitHub access in three places, each in beta: the Claude API, Claude Platform on AWS, and Claude Models on Google Cloud (Anthropic managed).

**Repository resource.** An entry of type `github_repository` attached to a session. It has an `id` (`ID` in C# and Go) that updates refer to, available from the session creation response or from a listing.

**`GET /v1/sessions/{session_id}/resources`.** The REST request that returns a session's resources.

**`ant beta:sessions:resources list`.** The command-line form of that same request, for use from a terminal.

**List method.** The SDK form of that request, which has four spellings:

| Spelling | Languages |
| --- | --- |
| `$client->beta->sessions->resources->list()` | PHP |
| `client.Beta.Sessions.Resources.List()` | Go, C# |
| `client.beta().sessions().resources().list()` | Rust, Java |
| `client.beta.sessions.resources.list()` | Ruby, TypeScript, Python |

**Session event stream.** The channel through which a developer streams events and steers the agent, including while it opens a pull request.

**Token rotation.** Replacing the `authorization_token` of a mounted repository on a running session. It changes the credential only, because a different set of mounted repositories requires a new session.